"Stop when the page is short" is the paging rule in a dashboard that an electronics distributor uses to show what each Claude role permits. It asks for 20 rows, gets fewer, and concludes it has everything. Some permissions never appear.

That rule is unsafe for `GET /v1/organizations/rbac_roles/{rbac_role_id}/permissions`, the Claude Enterprise Admin API endpoint that returns a custom role's permissions. Rows for features not enabled for the organization are omitted, so a page might hold fewer than `limit` rows while `has_more` is still `true`. The dashboard should decide by `has_more` rather than by counting rows.

The endpoint requires an Enterprise Admin API key with the `read:members` scope. The Python call is:

```python
client = anthropic.Anthropic()

permissions = client.beta.organization.rbac_roles.permissions.list(
    "rbac_role_01CdEfGhIjKlMnOpQrStUv", limit=20
)

for permission in permissions:
    print(permission.action)
```